Number range, denominator set, operation and representational form are the constraints that a confirmed focus for a math check can carry, and the teacher guide gives them a sentence to themselves. Around that sentence sit a description of what students do, put in a teacher's words, and a reason for this focus now. The whole runs to three or four short sentences about students and describes the mathematics, leaving out how the focus was decided. Anthropic's `k12-check-for-understanding` skill, in `anthropics/k12-teacher-skills`, calls this block the Focus callout.